An analyst covering utilities has watched an AI assistant gather financial data through a long session, and she worries that the numbers it remembers by the end are no longer the numbers it retrieved at the start. The earnings-preview-single skill, part of the S&P Global partner-built plugin in Anthropic's financial-services GitHub repository, handles this with Phase 6, "Verification & Calculations", which is marked mandatory. Before the report is generated, the skill instructs Claude to read every intermediate file back from `/tmp/earnings-preview/` with bash `cat` commands and to calculate from that clean data. The intermediate files hold raw tool results that were saved during research. Data integrity therefore rests on files rather than on compressed conversation context. A read-back command looks like this:

```bash
cat /tmp/earnings-preview/financials.csv
```